The owner of a plant-care chat app wants two changes from Claude Sonnet 5.5: cheaper replies overall, and a say over whether the model reasons before it answers. She assumes that one setting covers both. The Claude Messages API splits them. The `thinking` parameter decides whether Claude works through the problem in thinking blocks before the answer. The `effort` parameter, set as `output_config.effort`, decides how much work goes into the entire response, including text and tool calls. The two overlap in adaptive mode, where Claude determines when and how much to think, because effort then also sets how often and how deeply thinking happens. Adaptive thinking is the default on Claude Sonnet 5.5, so moving her app from the Claude API default of `high` down to `medium` affects the thinking as well as the reply.